For any major economy, a user of the LSEG plugin for Claude can keep watch on financial conditions, economic indicators, the shapes of yield curves and real rate decomposition, where a real rate is an interest rate adjusted for inflation. The plugin draws on LSEG's market data and analytics, and its listing names this monitoring workflow Macro & Rates Dashboard.